A salesperson heading into a renewal call wants to know the state of the account first: how much the customer uses the product, what recent interactions looked like, and whether anything points to risk. Building an agent that reviews those three things and briefs the account executive (AE) ahead of the call is the goal of one breakout in Anthropic's agent-sdk-workshop repository (`anthropics/agent-sdk-workshop`), the exercise named Account Intelligence Agent.